`Trigger`, `Keep` and `ClearAtLeast` are the three settings of `BetaClearToolUses20250919Edit`, a context editing type in the Anthropic C# SDK for the Claude API. Every one of them is optional. The configured edit is placed in the `Edits` list of a `BetaContextManagementConfig`, and that config is assigned to `ContextManagement`. Context editing is beta, so the request uses `client.Beta.Messages.*` and the flag `context-management-2025-06-27`.

```csharp
ContextManagement = new BetaContextManagementConfig
{
    Edits =
    [
        new BetaClearToolUses20250919Edit
        {
            Trigger = new BetaInputTokensTrigger(30000),
            Keep = new BetaToolUsesKeep(3),
            ClearAtLeast = new BetaInputTokensClearAtLeast(5000),
        },
    ],
},
```